**A Python `query()` loop that ends early and silently**

Suppose a Python program sends several messages through the Claude Agent SDK, and its `query()` loop finishes with some of them unanswered and no exception raised. This behavior is a streaming input problem, even though nothing was thrown. Streaming input trouble in the SDK also shows up as visible text, in the form of `Prompt stream failed; closing stdin`, `Claude Code process aborted by user`, or `Operation aborted`.